Staff at a publishing house began reporting that they could no longer sign in to the Google connectors in Claude Desktop. The administrator had registered the company's own OAuth client with Google, the app registration through which people sign in, and had not touched it since.

The fix lay on Google's side. As reported with Claude Desktop v20.3155.1 (2026-12-24), Google had begun to refuse clients that aren't marked for AI agents, and people then can't sign in to the organization's Google connectors. For third-party (3P) deployments, that release added a reminder in the Setup window to check the organization's own Google OAuth client. The reminder prompts the check, and the marking itself is done in the Google Cloud console. The administrator went there and marked the company's client for AI agents.